Every Sunday, Priya has Claude send a dozen lesson reminders to her piano students from her Outlook.com address, and she is tired of confirming each one. A friend whose company uses Claude Team said skipping confirmation was blocked there, so Priya assumes she is stuck.

Her case differs. Claude's Microsoft 365 connector has a per-tool permission, Always allow, that lets Claude use a tool without asking first. The limits on choosing "Always allow" don't apply to personal Microsoft accounts, which connect on Free, Pro, Max, and Ultra plans. On those plans, outside "Automatically approve" mode, Claude asks by default, and Priya can set the email-sending tool to Always allow herself.

Claude may then send without asking anyone, including in some scheduled tasks. Attribution, rate limits, and the attachment restriction still apply to the write tools.